A release manager has his team's scripts pinned to a 1.x build of Anthropic's command-line tool. He sees that the major number has moved and wants to know why before he lifts the pin.

The jump came with version 2.0.0 of the Anthropic CLI (`ant`), released 2026-10-21. It added support for the new API version `2026-10-21`, and that support was marked as a breaking change. It was the one breaking change listed for the release, and it is his reason to test the scripts against 2.0.0 or later before rolling out the upgrade.

The release also extended the operation that lists spend limits. It gained a `workspace_id` filter, which suits his script that looks at one workspace's limits, and the `usage_tier` scope type.